`enabled` is one of the two per-member settings in the `configs` of a client toolset (`computer_toolset_20260801` or `browser_toolset_20260801`) in the Claude Messages API. Disabling a member removes it from the tools Claude receives.

```json
{
  "type": "browser_toolset_20260801",
  "configs": { "javascript_exec": { "enabled": false } }
}
```

If a `tool_use` block still names the disabled member, your application should return an error `tool_result`. Disabling every member is rejected; omit the entry in that case.